`EnvironmentUrl` was added to the client in `Anthropic.Foundry` 0.3.0, a release of the Foundry package of the Anthropic C# SDK. The release date was 2026-01-06, and `EnvironmentUrl` was the only feature listed for that version. It came after version 0.2.0 of 2025-12-10 and before version 0.4.0 of 2026-01-14.